# Lab exercise: following a Helm upgrade of self-hosted Claude Managed Agents

This exercise covers the Kubernetes installation. An upgrade runs a migration, the database schema change that comes before server startup, as a Kubernetes Job. Work through each task, then compare with the solution.

**Task A. Find the migration Job's name.**

*Solution.* Query the server Deployment and add `-migrate` to the result:

```bash
server=$(kubectl -n cma-server get deployment -l anthropic.com/role=server -o jsonpath='{.items[*].metadata.name}')
echo "$server"
```

The Job is `$server-migrate`. A blank result is a cue to check which cluster `kubectl` points to.

**Task B. Choose the moment to read the migration log.**

*Solution.* Read it while `helm upgrade` is still waiting, during upgrades and rollbacks alike. Once the Job stops retrying, the log can disappear. If a failed upgrade's log is already gone, run `helm upgrade` again and read the log during that wait.

**Task C. Helm timed out. Name the next commands.**

*Solution.* They are inspection commands, run in the terminal where `$server` is set:

```bash
kubectl -n cma-server logs job/$server-migrate
kubectl -n cma-server get job $server-migrate
```

The Job outlives Helm's timeout. The migration is safe to repeat, yet an immediate second `helm upgrade` restarts any index build that has not finished. With a log that shows no problem, a large database might only need more time, so upgrade again after the Job finishes.

**Task D. The next attempt reports a conflict on `.spec.replicas`. Explain and fix it.**

*Solution.* The most recent change to the replica count came from something other than Helm. Read the full list of conflicting fields. When `.spec.replicas` is the only entry, repeat the same command with `--force-conflicts`.